**Verification Portal: the route without an account team**

Applying in the Verification Portal is the path to using Claude Opus 5.6 under legacy zero data retention (Legacy ZDR) for an organization that has no Anthropic account team. One group need not apply: organizations that already qualify for Enterprise Frontier Safeguards. Approval is not guaranteed, since some applicants are turned down. For an organization that has to apply, submitting is not sufficient either, because its existing arrangement starts to cover the model only after Anthropic approves the application.